**I moved from Claude Opus 5 to Claude Opus 5.6 and my requests with `tool_choice` type `any` now return 400. I figured thinking was the conflict, so should I change that setting or switch to type `tool`?**

Neither change helps. Claude Opus 5.6 rejects forced tool use in the Claude API: both forcing types, `tool` (a tool you name) and `any` (a tool Claude picks), return a 400 error whatever the thinking settings are. The full list of models that behave this way is Claude Fable 5.2, Claude Fable 5.1, Claude Mythos 5.2, Claude Mythos 5.1, Claude Opus 5.6, Claude Opus 5.5, Claude Sonnet 5.6 and Claude Sonnet 5.5. Other models, Claude Opus 5 among them, accept it.

On the listed models, use an alternative. One is to leave `tool_choice` at `auto`, ask for the tool in a `user` message, and check the response for a `tool_use` block.